A finance analyst hands Claude a spreadsheet job in Cowork, in Claude Desktop, and finds that Claude can't run any commands on her machine. The week before, her security team had blocked shell access for developers using Claude Code in the terminal.

The two events are connected. Cowork (local mode) runs Claude Code on the member's computer, so Claude Code's managed settings apply to Cowork tasks. A `permissions.deny` rule that denies `Bash` with no pattern also stops Claude from running shell commands in Cowork.

Her administrator should look for that rule in the computer's `managed-settings.json` file or in the Claude Code policy from the device management tool, and decide whether blocking Cowork's shell commands is intended. The rule stops applying to Cowork when the Claude Desktop policy sets `requireCoworkFullVmSandbox` to `true`.